**After a person approves a browser action, does the SDK verify the page still looks the same before executing it?**

No second check happens. In the browser toolset, in beta in Claude's Python and TypeScript SDKs, an approval rests on the most recent state report, which comes from the `_browser_state` method in Python or `browserState` in TypeScript.

The page is free to change once that report has been taken. When your `confirm` callable (the option that approves or refuses each call) says yes, the SDK runs the call without looking at the page again. What the approver judged and what the call acts on may therefore differ, so don't read an approval as proof that the page is unchanged.